**Q: How does srt get a JVM onto its proxy?**

On macOS and Linux, Anthropic Sandbox Runtime (srt) injects a small `-javaagent` through the `JAVA_TOOL_OPTIONS` environment variable. That variable carries only the path of the agent's jar; the proxy credential stays in `HTTPS_PROXY`. When the JVM starts, the agent does three things. It sets `http[s].proxyHost`/`Port` and `http.nonProxyHosts` from the proxy environment variables, it re-enables Basic auth for CONNECT tunnels, and it installs an Authenticator for the proxy endpoint. The agent is needed because the JVM ignores `HTTPS_PROXY` and `NO_PROXY` and accepts proxy credentials only through `java.net.Authenticator`.